**External Keys endpoints in the Claude API**

External Keys is a group of Claude API endpoints rooted at `/v1/organizations/external_keys`. They act on the external key configs that belong to an organization, and there are six of them: create, list, get, update, delete and validate.

```
POST   /v1/organizations/external_keys
GET    /v1/organizations/external_keys
GET    /v1/organizations/external_keys/{external_key_id}
POST   /v1/organizations/external_keys/{external_key_id}
DELETE /v1/organizations/external_keys/{external_key_id}
POST   /v1/organizations/external_keys/{external_key_id}/validate
```

The lines above follow the same order as the six operations.